**My document is already in Claude's Files API and I have its ID. Do I need to base64-encode it again to use it from Java?**

No, you can point at the stored file. The `DocumentBlockParam` builder in the Claude Java SDK has a `.fileSource(id)` shortcut that references a Files API document by its ID:

```java
DocumentBlockParam doc = DocumentBlockParam.builder().fileSource(id).build();
```

This call takes the place of `.source(...)` with a `Base64PdfSource` or `UrlPdfSource`, which are the choices for inline base64 data and for URLs. What you get is an ordinary `DocumentBlockParam`, so it is sent like any other document: wrap it in `ContentBlockParam.ofDocument(doc)` and pass it in the list given to `.addUserMessageOfContentBlockParams(...)`.